**I've just turned on php-lsp in Claude Code and I'm new to all this. My understanding is that enabling the plugin is the only step, and then Claude Code can jump to definitions in my PHP project. Have I got that right?**

Not quite, because there are two conditions. The php-lsp plugin has to be enabled, and the `intelephense` command, which is the Intelephense PHP language server, has to be on your `PATH`. When both are true, Claude Code can use four capabilities in PHP files: go-to-definition, find references, hover information, and diagnostics. If you have only enabled the plugin so far, install Intelephense globally, for example with `npm install -g intelephense`, and check that it is on your `PATH`.